**Server-side fallback with streaming on Claude Platform**

Server-side fallback, in which the server passes a refused request to another model, can be combined with streaming on Claude Platform. Streaming delivers a response piece by piece. An application that uses the two together can do three things: show text as it streams, mark the point where another model takes over, and find which model answered.